**Which tool for drafts, edits and brainstorms**

Brainstormed lists of options stay in the chat and never go into an artifact, the shared working copy of a document. Full sections are drafted with `create_file`, every edit is made with `str_replace`, and each change is followed by a link to the artifact for the user. Claude is given this division of work by the artifact management rules of doc-coauthoring, a skill defined in `skills/doc-coauthoring/SKILL.md` in Anthropic's anthropics/skills GitHub repository.